"Where did last month's sessions go?" asks Dana, who administers an internal support tool. A colleague archived a batch of them, and now her listing comes back shorter than she expects. This is the default behavior of List Sessions for Claude Managed Agents on Amazon Bedrock, a beta endpoint of the Claude API: archived sessions are left out unless the caller asks for them. Setting the boolean query parameter `include_archived` to true brings them into the results:

```
GET /anthropic/v1/sessions?include_archived=true
```

Dana can then tell the two groups apart from the response. Every session item has an `archived_at` field, which holds the date-time when the session was archived and is null for a session that has not been archived.